Finding, prioritizing, and fixing vulnerabilities before code ships is work shared by security and development teams. One application security platform for that work, offered on the Claude Marketplace, is Checkmarx. The marketplace listing labels it "AI-native Application Security" and presents it as powered by Claude, with agents meant to help teams move through those three steps faster.